**A worker that collects requests and handles them at the end**

A brokerage for used machinery runs a Claude Managed Agents agent with a custom valuation tool. Its client was written to gather pending tool requests and process them only after the agent goes quiet. The team now wants the agent to keep talking to sellers during valuations.

That calls for async tools (beta, select models; `async_tools` set to `{"type": "enabled"}` at session creation), and it brings a requirement for the client. Each tool call that waits on you has to be answered when its event arrives, so an existing client like this one might need an update.

A call "waits on you" while it needs a confirmation or a result from your application. In a self-hosted sandbox, the term also covers a call that needs one from your worker. The valuation call fits, because the brokerage's application supplies its result.